**No PROVEN verdict without a running legacy system**

A modernized module cannot be judged PROVEN if the original system will not run where the check takes place. In that situation the proof is trace-based, and Claude is required to state the limitation plainly. It is also recorded in `analysis/$system/equivalence/test-runs.json`, by setting `legacy.ran` to `false` and filling in `why`. The rule comes from `/code-modernization:modernize-verify`, the Code Modernization plugin command that gives each module a verdict of PROVEN, PARTLY PROVEN or NOT PROVEN.